**Self-test: interpreting the MCP tunnel client's `doctor` results**

The tunnel client in a Claude Enterprise MCP tunnel stack has a `doctor` command that shows how it connects to Anthropic. It is used to confirm that the client goes through an HTTP forward proxy. Decide what each result means before you read the answer.

**1. Both `relay.anthropic.com` hostnames have a `path` line that starts with `SKIP` and names the forward proxy. Both `auth` lines start with `OK`.**

The check passes. `SKIP` is the normal start of a `path` line, because testing the connection is the job of the `auth` check.

**2. Both `auth` lines start with `OK`, but one hostname has no `path` line that names the proxy.**

The check fails, since each hostname needs both lines. Set the forward proxy's address for the tunnel client; a Helm install takes it under `tunnel.client.extraEnv`. Look for a `NO_PROXY` entry that matches the hostname and remove it. Apply the change, then run `doctor` again.

**3. An `auth` line starts with `FAIL` on the first run.**

Change nothing yet, and repeat the command. The cause may be a deployment at Anthropic, which can produce a brief failure.

**4. The same line shows `FAIL` on the second run.**

Now investigate. Check the address that the client was given, check the forward proxy's settings, and find the message among the tunnel client errors.

**5. While reviewing those settings, you learn that the proxy caps how long a connection may last.**

Ask the network team to remove the cap. Whatever forward proxy the stack uses must set no time or size limit on the connection, in addition to having the other required settings.